Cursors in organization-wide Compliance API chat list queries (Claude Enterprise, no `user_ids[]`) are opaque pagination values bound to the sort key. An `after_id` issued under one `order_by` value is rejected with a 400 error under the other. Time-filter bounds have to match the sort key as well: `updated_at.*` bounds go with `order_by=updated_at`, and `created_at.*` bounds go with the default, `order_by=created_at`.